**Safety briefing: Computer Toolset Quickstart**

*What it is.* The Computer Toolset Quickstart in anthropics/claude-quickstarts is Anthropic's minimal Python and TypeScript example of `computer_toolset_20260801` over VNC. One toolset entry in `tools` exposes `screenshot`, `left_click`, `type` and the other desktop actions as separate tools, and a driver executes the model's calls on a desktop.

*The main risk.* According to the README, what appears on the screen steers what the model (by default `claude-sonnet-5-5`) does next, and a terminal with focus runs whatever it types. The instruction is to use a throwaway desktop inside a sandbox and not one's own.

*Network exposure.* The VNC server has no password, so it is started with `-localhost`. When it runs in a container, its port is published to the host's loopback only, with `-p 127.0.0.1:5900:5900`.

*Human approval.* The `run` script, which connects the model to the driver, sets the toolset's `confirm` option so that each call other than a screenshot is displayed and executes only after the user answers `y`. The `exercise` script, which drives the toolset with no model, supplies a `confirm` that approves all calls.

*Missing limits.* The example driver does not cap `wait`; it sleeps for as long as the model requests. It also does not recover when the VNC server goes silent. A screenshot fails after 10 seconds, every later screenshot fails too, and reconnecting means building a new driver.

*Required reading.* Before pointing the quickstart at anything else, the README asks developers to read "Running a computer toolset safely" in the SDK's tool helper docs, which exist for both Python and TypeScript.